**"Upgrading from research preview" and "Upgrade to a new release": reading that comes before a deploy**

"Upgrading from research preview" is the guidance to read before deploying a change to a Claude Enterprise MCP tunnel that is a research preview tunnel in claude.ai. Its page gives it away with a **Beta** badge, a **Beta token**, or the lack of a **Connect tokens** section. "Upgrade to a new release" is the starting point for a new release, which it verifies and prepares ahead of deployment.